Struggling students who might otherwise stay silent become easier for instructors to identify when the activity of each group is visible. Seeing where groups get stuck lets an instructor intervene at the specific point where help is needed and focus teaching energy there. Yoonseok Yang attributes this ability to Pensive, the Claude-powered AI teaching assistant platform that he co-founded, in Anthropic's case study on the company.